With telemetry turned off in Claude Code, one subcommand of the `claude-api` Agent Skill is not available. The same is true when Claude Code runs through a Claude apps gateway or a cloud platform. The subcommand also needs Claude Code at its latest version. Its purpose is writing code to check end customers' eligibility for ZDR, short for zero data retention, and it is invoked as `/claude-api customer-zdr-eligibility`.